**When an MCP server needs an answer from the user**

Sometimes a Model Context Protocol (MCP) server cannot finish a request until the user supplies something. In protocol version `2026-07-28`, the server asks for it within its reply to that request. The client passes the question to the host application, collects the user's response, and resends the original request with the input included. Only then does the server deliver its response. The reply that sets this off is an `InputRequiredResult`, for example one containing `elicitation/create` for elicitation (asking the user for input).